**Q: The OpenShell gateway container is up and reports "Connected". What do I run next to get the openshell-policy demo going through the ops container?**

The openshell-policy quickstart in Anthropic's claude-quickstarts repository lists this sequence:

```sh
scripts/ops make test
scripts/ops make keys && scripts/ops make check
make apply && make image
scripts/ops make openshell-settings
scripts/ops make enforce-check
scripts/ops make dispatcher                 # and, in their own terminals:
OPS_ANT_PROFILE=1 scripts/ops make reviewer
scripts/ops make audit
OPS_ANT_PROFILE=1 scripts/ops make demo
```

The `scripts/ops` prefix runs a command in the ops container beside the NVIDIA OpenShell gateway, while `make apply` and `make image` run on the machine itself. After the dispatcher is started, the reviewer, the audit target and the demo each get their own terminal. `OPS_ANT_PROFILE=1` mounts your `ant auth login` profile read-only for the reviewer and the demo, and it must never be set for the dispatcher.